**Easy way to remember `client_id` versus `scope` in the Entra request?**

*I mix them up every time I set up another AKS service for the Claude API.*

Think sender and recipient. `client_id` says who is calling: the managed identity, whose client ID the workload identity webhook injects into the pod as `AZURE_CLIENT_ID`. `scope` says whom the token is addressed to: the app registration that represents the Claude API audience in your Entra tenant, whose client ID is written `<APP_ID>`.

```python
"client_id": os.environ["AZURE_CLIENT_ID"],  # caller: managed identity
"scope": "api://<APP_ID>/.default",          # audience: app registration
```

Both values are client IDs, but they identify different objects. Do not substitute one for the other.